`thinking_mode` controls how thinking is sent in Anthropic's commerce-agents repository. Every call on `model`, along with the merchant's analysis delegate on `analysis_model`, sends thinking in that mode at the role config's `thinking_effort`. Model support for the two modes differs:

```
adaptive        default; accepted by every model from 4.6 on
between_tools   accepted only by the models that document it
```